To run a Claude API request at high effort from Rust, the effort value is placed inside the request's output configuration. In the beta `anthropic` crate that means creating `OutputConfig::new()`, calling `.effort(EffortLevel::High)` on it, and handing the result to the `output_config` setter of the message parameters. The two types involved live in `anthropic::types::messages`, next to `MessageCreateParams`.

```rust
use anthropic::types::messages::{EffortLevel, MessageCreateParams, MessageParam, OutputConfig};

let params = MessageCreateParams::new("claude-opus-5-6", [MessageParam::user("Hello")], 16000)
    .output_config(OutputConfig::new().effort(EffortLevel::High));
```